**We keep verified checkpoints around for a long time. When Anthropic rotates the log's signing key, do the saved ones stop verifying?**

In a planned rotation, they keep verifying. For the Access Transparency transparency log (beta, Compliance API), a rotation works as a cutover: starting at some checkpoint, the new key signs new checkpoints and the key it replaces no longer does.

With a planned rotation, `log_keys` in the response from `GET /v1/compliance/transparency_log/keys` shows the new key before it has signed anything. Earlier keys also remain in the array. A checkpoint you stored before the cutover carries the old key's `key_hash` in its signature line, so you can still find that key in the set and check the signature with it.